**If I only need a month's invoice total from Zoho Books, I shouldn't have to fetch every invoice and add them up myself. Is there a cheaper way?**

There is. The Zoho Books reference for the month-end-prep skill in Anthropic's small-business plugin says `response_option=3` returns count and totals only, which makes it a cheaper way to get sums from the connector than listing every document. The skill uses it with `list_invoices`, passing `date_start` and `date_end` plus `response_option=3` to get the summed `total` of invoiced revenue. Because only the count and totals come back, work that compares individual documents, such as the duplicate scan, still needs the full list.